When a person has to review a tool's calls in Claude Managed Agents, the right permission policy is `always_ask`, which pauses for confirmation. Server-side evaluation is no substitute, because calls the server considers safe execute before a human has looked at them. In that mode the server weighs the tool, the input and the session up to that point. It may let the call through, stop to request approval as `always_ask` does, or refuse, which hands the agent an error tool result that the client has no way to override. This mode is the `auto` policy, written `{"type":"auto"}`.